**I'm new to this. What do I change on my Mac so Claude can test my iPhone app from a project?**

Both changes are in Claude Desktop under **Settings > Code**:

1. Set the Remote Control dropdown to either **Continue and start new sessions** or **Only start new sessions**. Remote Control lets Claude work on your Mac, where the simulator runs, instead of in the cloud, which is the default for Projects.
2. Add your app's folder to the **Folders** list so that Claude can edit files and run commands in it.

You need Claude Desktop v19.28495.0 or later, and on Team and Enterprise plans your organization must have Remote Control on. The test appears in Claude Code Desktop's iOS Simulator pane, a public beta on macOS.